`CHARACTER_LIMIT`, the cap on an MCP tool's response length, comes with a rule in the mcp-builder skill's Node/TypeScript MCP Server Implementation Guide (SDK v2): stay under it by returning fewer items, and never by cutting text. Two things stay correct as a result. The pagination field `next_offset` points at the first item that was left out, and the JSON text still matches `structuredContent`, the structured data in the same result.